**`trace_id` and `span_id` on Claude Code events**

`trace_id` and `span_id` are the identifiers that place a Claude Code OpenTelemetry event inside a distributed trace. When tracing is on, any event emitted while a span is active carries that span's two values. Tracing is a beta feature and is off by default. It needs the two enabling variables below plus a traces exporter:

```bash
export CLAUDE_CODE_ENABLE_TELEMETRY=1
export CLAUDE_CODE_ENHANCED_TELEMETRY_BETA=1
export OTEL_TRACES_EXPORTER=otlp
```